Whether Anthropic staff can see raw conversations through the company's usage analysis depends on which kind of analysis is meant. For research and aggregate studies of product use, the analysis system opens neither raw user conversations nor customer-specific data to employees. That system is Clio. The exception to keep in mind is the separate safety-focused version of Clio, because what it produces can be connected to individual accounts, and only a few authorized staff may view it.